**I know this model's default effort from using the Messages API. Can I leave `effort` out of my Managed Agents update and get that same level?**

Don't count on it. When an update to a new model omits `effort`, Claude Managed Agents (beta) applies a default level for that model, provided the model takes an effort level. That default might differ from the model's Messages API default. Your agent's previous level isn't kept either, because the update replaces the whole `model` value.

Choose the level again for each new model, starting from that model's recommended level, and send it explicitly inside the `model` object, as in `{"id": "claude-opus-5-6", "effort": "medium"}`. Here `"medium"` is only an example. C# and Go spell the field `Effort`.